**What Claude Code records about an artifact fetch (TypeScript Agent SDK)**

When Claude uses `WebFetch` on an artifact that its session can publish to, Claude Code can note three things. The artifact's name goes in `slug`. The version put on record goes in `ver`, which is left out if no version was recorded. A read in which Claude didn't receive the artifact's full source is flagged with `seeded: false`, available from Agent SDK v0.3.239. The TypeScript type allows `seeded` only to be `false` or absent. All three belong to the `artifactRead` object of `WebFetchOutput`, which application code needn't act on.